**Found a file called `narrative.md` in my `/claude-api hillclimb` output. What is it, and who writes it?**

The model running the loop writes it. `narrative.md` is a running executive summary of every harness change tried on your Claude app so far and the effect each one had, covering all rounds and not only the latest. To produce it, the model reads all of the `vN/change.md` rationales and `vN/summary.json` results, where `vN/` is each round's directory. The output is one short paragraph that says which variant is currently winning and why, in terms of the changes. A typical sentence reads: "v4 has the best recall, but v3's prompt tightening traded a little recall for precision and nets the higher overall score."